**Q: I saw "Cosmos by Harness" in the Claude Marketplace. What kind of product is it?**

Cosmos by Harness appears in the Claude Marketplace on claude.com under the label "Software factory platform", and it is marked "Powered by Claude". Its listing describes it as a software factory, meaning a system that takes engineering work from ticket to production. In the listing's account, agents work autonomously along that path and humans stay in the loop. The tagline reads: "Your software factory, ticket to production with agents working autonomously and humans in the loop."